Balancing performance against cost across diverse automotive use cases led Cox Automotive to match the model to the task, Anthropic's case study explains. High-volume scenarios that called for rapid responses went to Claude 3.5 Haiku. For complex work that needed deeper comprehension, including analysis of the company's internal data catalog and the writing of detailed dataset table and column descriptions, it could choose Claude 3.5 Sonnet.